**A background agent and a chat-style assistant may not spend tokens alike**

Two coding tools can run the same model and still differ in behavior and token usage: one takes a single request and works asynchronously on its own, while the other trades messages with a developer over several turns. For builders on Claude Sonnet 5, Anthropic's advice for maximizing performance and token efficiency together favors the more autonomous shape. Ask less of the human, offer something like an auto mode, and set the effort parameter, which tunes intelligence against token spend, to `high` or `xhigh`.